**Q: I pay for API usage rather than a subscription. Before I sign in to Claude Code in VS Code, will it add anything to my Console organization? I keep a tidy list of keys.**

Yes, with the standard option. Clicking **Anthropic Console** on the sign-in screen of the Claude Code extension for VS Code uses your Claude Console account, and Claude Code creates an API key in your Console organization when you sign in. To avoid that, look for a button labeled **Anthropic Console (no API key)**. If you see it, you can pay for API usage without creating an API key, but the button may not be shown. Either way, you finish signing in from your browser.